`X-MCP-Readonly` is a request header that restricts GitHub's remote MCP server to its read-only tools on a Claude custom connector, with no GitHub App to register. Enter the base URL `https://api.githubcopilot.com/mcp/`, add a request header, choose **Custom header**, and give `X-MCP-Readonly` as the name and `true` as the value. The limit applies to everyone who uses the connector. For a GitHub connector that has already been added, each person can set its write tools to **Blocked** under **Tool permissions** on the connector's page.